Whenever the developer of a golf club's tee-time assistant needs Claude Console, he switches his laptop to a phone hotspot. On the clubhouse network the Console opens, but signing in fails. That network limits outgoing traffic and already allows Anthropic's inbound IP addresses, the destinations used to reach the Claude API, Claude Console and claude.ai.

A blocked browser check is one possible cause. Claude Console and claude.ai load resources from other hosts that the inbound addresses don't cover. Sign-in loads a check from hCaptcha and can fail if that check is blocked.

To let the check load, the network should also allow these hosts:

```text
hcaptcha.com
*.hcaptcha.com
```

They are additions. The rules for `160.79.104.0/23`, `153.61.224.0/22` and `2607:6bc0::/48` stay in place.